**Q: I deployed our MCP tunnel stack myself and have the developer role in our Claude Platform organization. Shouldn't that be enough to archive the tunnel?**

The developer role isn't enough. In the Claude Console, it lets you view the **MCP tunnels** page and each tunnel's details, but not change them. Archiving an MCP tunnel (the research preview feature that routes traffic to MCP servers in your private network) requires the admin role in your organization.

The same admin role covers creating tunnels, rotating the tunnel token, and managing certificates. Ask an organization admin to select the tunnel's workspace, open the tunnel's row menu on the MCP tunnels page, and choose **Archive**. Tell them exactly which tunnel you mean, because archiving is immediate and permanent.